Every quarter Elena swaps out the secrets stored in her team's CI system, and she has scripted most of the work. One secret resists scripting: the token that lets a pipeline start a Claude Code routine through the experimental endpoint `POST https://api.anthropic.com/v1/claude_code/routines/{routine_id}/fire`. A routine is a prompt, repositories and connectors saved in Claude Code on the web.

There is no public API for managing these bearer tokens. Elena generates and revokes them by hand in the routine's API trigger settings at claude.ai/code/routines. Generating a new token revokes the previous one, so the pipeline's old value stops matching the routine and its requests get 401 `authentication_error` until the stored secret is updated. The new token is shown once and cannot be retrieved later, so she copies it straight into the CI secret, which her workflow reads as `ROUTINE_FIRE_TOKEN`.